**`/code-review` on Graphite and git-town stacks**

`/code-review` in Claude Code normally measures your branch against the `origin` remote's default branch when you give it no target. A branch stacked with Graphite or git-town is handled differently. From Claude Code v2.1.347 onward, the command compares such a branch against its parent branch when it detects the stack. This applies to runs without a target, and it depends on the stack being detected.